The `id` of a Safety Case, such as `rvc_01Hq3Zt8KpWv5NcR2yLbXs7D`, is the key for updating your stored copy when polling Anthropic's Safety Cases API, a beta part of the Compliance API. Two behaviors make the same case show up more than once. The API includes Safety Cases slightly older than the time sent in `updated_at[gte]`, and it returns a Safety Case again when the case closes or gets a Safety Notice, a message from Anthropic. Update the existing record for that `id` each time.